**What `load_test_mode` covers**

`load_test_mode` makes a Claude apps gateway (Claude Code v2.1.282 or later) answer with canned replies instead of calling a model provider. A test in this mode exercises the gateway, your Postgres, and everything in front of the gateway. It leaves out the provider's limits, speed, and network path, along with the wait at each replica's limit on concurrent upstream requests. A replica still logs the `client requests are open` warning when more requests are open than that limit, which is the point where production requests start to wait.